`api.github.com` is a conditional egress host, on port 443, for Claude Code self-hosted environments, where cloud sessions run on runners inside your network (public beta, Team and Enterprise plans). It is needed when two things are true: the runner image includes the GitHub CLI, and sessions are given a github.com credential such as a `GH_TOKEN`. Whether the runner uses `--use-anthropic-git-proxy` makes no difference to this requirement.